**Approver's notes on an access request for claude.ai project tagging**

*Request:* An operations engineer wants to label claude.ai projects through the project tag endpoints and asks for "whatever access lets me find project IDs and set tags, on one key." The parent organization has two linked Claude organizations.

**Setting tags: approved, two keys.** The project tag endpoints are a beta feature, used with the beta header `ce-project-tags-2026-10-09`, and they are called with an Admin API key. One key will not cover both organizations, because every Claude organization linked under a parent needs an Admin API key of its own.

**Spend export: approved.** Export CSV on the spend by project or tag page in claude.ai depends on the person's role. The engineer needs a role that can view spend by project.

**Claude Enterprise Analytics API: approved.** Two conditions apply: the API has to be turned on, and the `read:analytics` scope is required. The engineer should expect to call two listings. Get Chat Project Usage reports classic projects that saw chat activity during the requested period. `GET /v1/organizations/analytics/projects` covers the other kind, projects in the new projects experience, and returns those with activity during the period.

**Compliance API on the tagging key: declined.** List projects works only when the Compliance API is turned on and the key carries `read:compliance_user_data`. That scope reaches far beyond project listings: whoever holds such a key can read every chat, file, and project in the organization. If the engineer later shows that the export and the Analytics API leave gaps, issue the scope on a separate key that is not used to set project tags.